**Authorization server redirects for managed MCP servers**

The authorization server of a managed MCP server, a connector that an organization deploys to Claude Desktop on 3P, can't rely on redirects for metadata and token requests. No version of Claude Desktop follows a redirect from the authorization server on those requests. The allowance in version 20.10192.0 or later for an HTTP 307 or 308 that changes only a trailing slash covers the managed server itself and doesn't extend to its authorization server.